**Q: Re-exported `ANTHROPIC_AUTH_TOKEN` from my `ant` admin profile. Still 401. Next move?**

Sign in again, then export once more. Rerunning `export` is only the first remedy for an expired `org:admin` token. When 401 responses persist after it, repeat the same `ant auth login` command that you originally used for your Claude Console organization, and follow it with the `export` command so the shell picks up the token:

```bash
ant auth login --profile admin --admin
export ANTHROPIC_AUTH_TOKEN=$(ant auth print-credentials \
  --profile admin --access-token)
```

Match your original flags. If you first signed in with `--scope "org:admin"` in place of `--admin`, use that form again here rather than the one shown above.